**Recovering from a problematic scvi-tools upgrade**

When an upgrade of scvi-tools leads to problems, the recommended recovery is to remove the package with `pip uninstall scvi-tools`, empty pip's cache with `pip cache purge`, and reinstall with `pip install scvi-tools`. Anthropic's bio-research plugin, in the knowledge-work-plugins repository, calls this sequence a clean install. Its scvi-tools `environment_setup.md` presents it as the fallback after the ordinary `pip install --upgrade` commands, to be used only if there are issues.

```bash
# If you have issues, clean install
pip uninstall scvi-tools
pip cache purge
pip install scvi-tools
```